**Finding out what is inside a server you run**

When a vulnerability is announced in an MCP SDK, you need to know whether a server on your machine uses that SDK and which version it contains. You also want a way to confirm who built the artifact in the first place. Signatures, build attestations, and software bills of materials (SBOMs) let you verify both the builder and the contents. Together they are known as provenance metadata, and a local Model Context Protocol (MCP) server that ships with them is preferable to one that does not.